`max_tokens` as the stop reason of a streamed Claude API response means that any `tool_use` input in it may be cut off. The Anthropic Python SDK's tolerant parser still returns a valid partial object for such input, so successful parsing proves nothing about completeness. A manual tool loop must not run the tool. It raises an error instead, and the request is retried with a higher `max_tokens` value.

```python
if response.stop_reason == "max_tokens":
    raise RuntimeError("tool input truncated; retry with a higher max_tokens")
```